Two sisters in Ohio hear about an assistant that sends a briefing each morning and handles tasks in the background. Dana is a freelance translator who pays for her own Claude Pro subscription. Her sister Ruth uses Claude at work through her employer's Team plan. Both want to know whether they can get it.

The assistant is Claude Duet, Anthropic's proactive agent, and the answer differs for each of them. Claude Duet is a research preview on a waitlist for Claude Pro and Max subscribers in the US. Dana meets both conditions, the plan and the country, so her route is the waitlist, and her subscription alone does not skip it. Ruth's work account does not qualify, because Team and Enterprise plans are not included yet.